**Method of the run1-toml difference report**

The run1-toml difference report, in Anthropic's `code-migration-kit-with-claude-code` repository, compared two TypeScript translations of `encoder.py` from toml 0.10.2: Translation A (rulebook) and Translation B (scratch baseline). Both were normalized with prettier before comparison. Naming convention, meaning B's camelCase, was excluded, as was pure formatting. The report verified its behavioral claims by executing the Python original and a faithful extraction of A's string logic, so the outputs it quotes are "actual, not predicted."